**Q: I assumed the `type` field in the Compliance API's file deletion response would tell me what kind of file I removed, like a PDF or an image. Mine just says `claude_file_deleted`. Is something wrong?**

Nothing is wrong. When you call `DELETE /v1/compliance/apps/chats/files/{claude_file_id}` in the Claude API's Compliance API, the `type` field in the response does not describe the file's format. It is a constant string that confirms the deletion, and both its value and its default are `"claude_file_deleted"`:

```json
"type": "claude_file_deleted"
```

The field is marked optional in the response, so your parsing code should not fail if it is absent. The deletion that it confirms is permanent and cannot be undone.